The team behind a travel-booking agent on the Claude API wrote their own logic for choosing tools. While the traveler compares flights, the `tools` list holds flight tools; once talk turns to lodging, the code removes those and adds hotel tools. Each swap is followed by a loss of prompt cache hits.

The swapping is the cause. Prompt caching reuses a matching prefix, meaning the unchanged opening part of a request, and adding or removing tools in the middle of a session invalidates the cache.

For agents that need different tools at different stages, the workaround is tool search. Claude discovers tools dynamically by searching the tool set, and the schemas it finds are appended, with nothing swapped out. When the traveler moves on to hotels, the hotel definitions are added to what is already there, so the existing cached prefix is preserved.